**Sign-in fails with AADSTS9010010**

Microsoft Entra error `AADSTS9010010` is one example of an identity provider rejecting the OAuth `resource` parameter that Claude Desktop sends for a managed MCP server. In that situation only, an administrator can have Claude Desktop drop the parameter by turning **Omit resource parameter** **On** (`oauth.omitResource` as `true` in MDM or bootstrap configuration). Choose **Scope** carefully afterward, since it alone identifies the API that the token is for. Claude Desktop performs no check that it matches, so entering another API's scope can deliver that API's token to this MCP server.